**Q: Am I right that the markdown below the frontmatter in a plugin's `.local.md` file can hold a prompt for Claude, and isn't limited to notes for people?**

Yes. The plugin-settings skill in Anthropic's plugin-dev toolkit for Claude Code names four things that the markdown body of a `.claude/plugin-name.local.md` file can contain: task descriptions, additional instructions, prompts to feed back to Claude, and documentation or notes. The body is the part after the closing `---` of the YAML frontmatter, which holds the structured settings. Notes for people are one valid use. The skill's example file `.claude/my-plugin.local.md` uses its body that way, stating that the plugin is configured for standard validation mode and telling readers to contact @team-lead with questions.